**Q: I read that only the first host renews the cert on a multi-host MCP tunnel. Our platform team issues ours, though. Same rule?**

That rule covers a different case. For a Claude Enterprise MCP tunnel on several Docker Compose hosts, first-host-only renewal applies when the setup component issues the server certificate: the first host renews it about every 60 days, and you copy the result to the added hosts.

Since your team issues the certificate, follow the procedure for renewing your own server certificate on each host. With two hosts, that means carrying out the renewal on both, so list every host of the tunnel in your renewal plan.